`server_timeout_minutes` is a top-level Claude API request field that shortens the server timeout, meaning the length of time the API works on a single request. The default timeout is 60 minutes. The field accepts an integer from 15 to 60, and the request must also send `resumption-2026-10-08`, the beta header for Resumable Messages. This fragment of a request body sets a 20-minute timeout:

```json
{
  "server_timeout_minutes": 20
}
```